"Who vouched for this?" asks a team lead at a cycling apparel brand, looking at a status page that shows the company's Claude Enterprise Security posture. The page's Enterprise Admin API key holds `read:compliance_org_data`, which reads Security posture through the Compliance API, and the developer wants to add the person behind each attestation.

A key reads who made a Security posture attestation in either of two ways:

* It holds `read:org_audit`, the read-only audit scope that only the primary owner can put on a key.
* It holds both `read:compliance_user_data` and `read:compliance_org_data`.

Either way, the information appears only where the endpoint returns it for the organization, so the page should tolerate its absence. Both routes widen access: `read:compliance_user_data` reads chats, files, projects and artifacts, and `read:org_audit` does so where the Compliance API is enabled. Compliance API scopes work only while that API is on.